**The two format errors for `console.url` in self-hosted Managed Agents**

`console.url` gives risk detection emails their link to the console of a self-hosted Claude Managed Agents server. Its value is limited to a scheme, host, and port, and the scheme must be `https`. A different scheme logs `console.url is not an https URL`. A path after the host and port logs `console.url carries a path`. Correct the address and restart the server.